**Self-test: Claude API tool use, with answers**

**1. A colleague has a script that makes one hardcoded tool call to Claude. What does it lack compared with the finished agent in Anthropic's "Build a tool-using agent" tutorial?**
It lacks support for multiple tools, for parallel tool calls, and for tool errors. With those three, the tutorial's calendar agent counts as production-shaped.

**2. Name everything in the tool-use protocol that a hand-written loop touches.**
There are five elements. Two are content blocks: `tool_use` (Claude's call) and `tool_result` (your reply). One is the `tool_use_id` that matches a reply to its call. The other two are signals: `stop_reason` on the response, and `is_error` on a failed result.

**3. Your agent, running on `claude-opus-5-6` as in the tutorial, returns a result with `is_error: true`. What can happen next?**
Claude reads the error text. It may then try again with fixed input, put a clarifying question to the user, or describe the limitation it hit.

**4. Match each call to the SDK in which it starts the beta tool runner, the abstraction that runs the tool loop for you.**
(a) `client.Beta.Messages.NewToolRunner()`
(b) `$client->beta->messages->toolRunner()`
(c) `client.beta.messages.toolRunner()`
(d) `client.Beta.Messages.ToolRunner()`
(e) `client.beta().messages().toolRunner()`
(f) `client.beta.messages.tool_runner()`
The answers are (a) Go, (b) PHP, (c) TypeScript, (d) C#, (e) Java and (f) Python. Python is the only one of the six with an underscore in the method name.